The Files API on the Claude Platform lets developers upload files and then reference them in the Messages API and in the code execution tool. It launched in beta on May 22, 2025. The code execution tool entered beta on that same date, letting Claude run Python code in a secure, sandboxed environment. Version 2 of the tool, launched in beta on September 2, 2025, replaced the Python-only original with Bash command execution and direct file manipulation.